**The `resource` field of an RBAC role permission**

`resource` states what a permission applies to in the response of the Claude API's List RBAC Role Permissions endpoint, part of the RBAC (role-based access control) Roles API for Claude Enterprise organizations only. It is a tagged union: its `type` names the kind of resource and determines which identifier fields are present.

| `type` | Identifier fields |
|---|---|
| `organization` | `organization_id` (a UUID) |
| `connector_tool` | `connector_id`, `tool_name` |
| `connector_scope` | `connector_id`, `scope` |
| `connector` | `connector_id` |
| `all_connectors` | none |